A nightly provisioning script written by Olga, a platform developer, stores a payment provider's key for Claude Tag sessions. One night the call timed out, and she could not tell whether the key had been saved. She considered adding a manual check before any retry.

The beta Create Bundle Credential endpoint of the Claude API makes that unnecessary. This endpoint, `POST /v1/organizations/claude_tag/bundles/{bundle_id}/credentials`, adds a secret for an outside service to a Claude Tag Bundle, and the request can be sent again after a timeout or a 5xx error. If the earlier attempt stored the credential, the repeated request returns HTTP 409.

Olga's script can resend the same body and read a 409 on the retry as a sign that the credential was stored. The error code `credential_already_exists`, found in `error.details.error_code`, means that the Bundle has another credential with the same `allowed_hosts` and `path_prefixes`.